**Letting a server run a long job while you work in VS Code or the desktop app**

Suppose you want a Model Context Protocol (MCP) server to carry out a lengthy export on its own side while you use Claude Code in VS Code or in a local desktop app session. Check two things first: the Claude Code version has to be v2.1.331 or newer, and feature-flag fetching has to be on for the session. With a claude.ai connector in the desktop app, also confirm Claude Desktop v18.57950.2 or newer. The feature these requirements unlock is called MCP tasks.